**Too many tunnel clients for one MCP tunnel**

Shutting down a tunnel client you can spare is the fix once `relay reports this tunnel at capacity` turns up in a client's log on a Claude Enterprise MCP tunnel. Aim to stay under the tunnel maximum afterward. Some Helm installs must operate exactly at the limit, and those need a different rollout strategy. For a Helm install that can shrink, set a lower value for `gateway.replicaCount`, then apply the change.